Child first, parent second: two update calls in the Claude Managed Agents (beta) PHP SDK follow that argument order. To change a credential held in a vault (a store of MCP server credentials), `$client->beta->vaults->credentials->update` takes `$credential->id` positionally and then the named argument `vaultID`. To change a resource attached to a session, `$client->beta->sessions->resources->update` takes the resource ID positionally and then `sessionID`. Creating a credential differs, since `$client->beta->vaults->credentials->create` has no leading positional ID and names the vault with `vaultID: $vault->id`.